Enrollment of the parent organization in Centralized Management hides the claude.ai control for joining a Claude Console organization to a Claude Enterprise organization, and so does a hybrid deployment. The control also stays absent until the organization has a parent and has completed **Verify your domain(s)** in SSO setup. With those conditions met, the primary owner of the Enterprise organization opens `claude.ai/admin-settings/organization` (Organization and access, within **Organization settings**) and links the two through the **Merge organizations** section.